It is Sunday evening, and a first-year teacher has nothing written for a class later in the week. She needs a plan she can teach from, it has to match academic standards, and she would prefer that it fit the curriculum her school already uses.

The skill made for this is `k12-lesson-plan-creation`, one of four in the anthropics/k12-teacher-skills repository. It builds classroom-ready, standards-aligned lesson plans. Alignment to a teacher's own curriculum is optional, so she can have the plan follow her school's curriculum, while a colleague without that need can skip it. The skills in the repository are written to use the Learning Commons Knowledge Graph connector, which gives Claude access to academic standards across all 50 states. If she has a Claude for Teachers account, the skill is already installed.